The `id` of a Claude Tag Slack workspace, as returned by the Anthropic Terraform provider's `anthropic_beta_claude_tag_slack_workspaces` data source, is a string that starts with `slws_`. It stays the same for as long as the workspace is set up. Removing a workspace and setting it up again produces a different `id`, and the earlier one keeps returning 404. To learn the new value, look the workspace up by its Slack identifier.